**"Allow attribution to individual users" toggle**

"Allow attribution to individual users" is an optional setting for smart reports, the Claude Enterprise analyses of team usage. It sits in the Analytics section of Organization settings > Capabilities, where an Owner or Primary Owner can turn it on, and it is off by default. The toggle controls whether report viewers can ever see who ran a given session. While it stays off, every drilldown shows "User" in place of a name and hides session IDs.